StackBlitz integrated Claude into Bolt and, according to Anthropic's article "Building AI agents for startups" (November 3, 2025), went from zero to $4M in annual recurring revenue (ARR) in 4 weeks afterward. Anthropic also reported that users saw a 99% reduction in application development costs while maintaining production-ready quality. The article uses the case to illustrate speed without loss of quality.